A farm co-op's members text questions about grain delivery slots to an assistant built on Claude. Its test script compares answers for quality, but records timing and cost only when someone remembers, and then subtracts them from the score.

The `/claude-api build-eval` workflow handles these as side-channel metrics: measurements other than quality, such as time per turn, cost per call and output tokens. The ones that the app's owner picked are recorded on every case, whichever grader judges quality, be it a programmatic check, a pairwise comparison or a rubric. They appear as separate columns alongside the quality score and are not folded into it. Absolute numbers are reported first, in a form like "19.8 s/turn, $0.031/call, 480 output tokens", and relative changes against a baseline follow after that.